An admin who wants predictable consumption on Claude Enterprise can fix one known model as the starting point for new conversations until they change it; that option is "Choose your own." An admin who wants no manual upkeep as new models ship can pick "Anthropic recommended," which today means Opus for Claude Code and Claude Cowork and Sonnet for chat and the unified Claude experience. Both options live under Organization settings > Models and set the organization's default model.